**Opening a backgrounded session that never ran a turn**

You can move a Claude Code conversation to the background, and the resulting session may stop before it takes any turn itself. Opening it later resumes the conversation it came from. When that conversation can't be located, Claude Code refuses to open the session, and you can recover with `claude respawn <id>` or with a second `Enter` on the row, which starts over with an empty conversation. The refusal is worded as a `restart this session fresh` hint in agent view (research preview) and as `This session has no saved transcript` from `claude attach`.